**I set `prefix_mismatch_behavior`, but the Claude API still says my thinking blocks "cannot be modified." Isn't that setting supposed to fix thinking block errors?**

You're dealing with two separate failures, and the wording tells them apart:

- The prefix check produces an error saying that a block is bound to a different conversation.
- The modified-blocks error is a 400 `invalid_request_error` saying that `thinking` or `redacted_thinking` blocks in the latest assistant message cannot be modified.

Yours is the second kind, and setting `prefix_mismatch_behavior` might not clear it. It arises when the thinking blocks you send don't match what the API returned. Find the block at the position named at the start of the message. With tool use, resend all `thinking` and `redacted_thinking` blocks unchanged, including those with an empty `thinking` field.